**`AuthResult` values in the Zoom Meeting SDK for Windows**

`AuthResult` describes the outcome of authentication in the Zoom Meeting SDK for Windows, and `IAuthService` returns it from `GetAuthResult()`. The Windows reference in the Zoom plugin of Anthropic's knowledge-work-plugins repository lists four values.

| Result | Description |
|---|---|
| `AUTHRET_SUCCESS` | Authentication successful |
| `AUTHRET_KEYORSECRETEMPTY` | Key or secret empty |
| `AUTHRET_JWTTOKENWRONG` | JWT token invalid |
| `AUTHRET_OVERTIME` | Operation timed out |